# Four Interactive Command Patterns Compared

Claude Code slash commands can gather input through the AskUserQuestion tool, which presents questions with selectable options. The interactive-commands reference of the command-development skill (plugin-dev plugin, anthropics/claude-plugins-official) describes numbered patterns for doing so. The first four differ in how they arrange their questions and in what they do with the answers.

| Pattern | Shape of the questioning | Example |
|---|---|---|
| 1. Simple Yes/No Decision | One confirmation before a destructive operation | Deleting all cached data |
| 2. Multiple Configuration Questions | Several questions in a single call | Project configuration |
| 3. Conditional Question Flow | One opening question, then a branch | Deployment complexity |
| 4. Iterative Collection | A count, then one call per item | Team member roles |

Pattern 1 states what will be deleted and offers Yes and No under the header "Confirm". A "Yes" leads to execution and a completion report, while a "No" cancels and exits without changes.

Pattern 2 sends its questions together and processes all the answers at once to produce a cohesive configuration. Its four sample questions cover language, test framework, CI/CD platform and features, and the features question lets the user select more than one option.

In Pattern 3, the first answer decides what is asked next. "Simple" brings no further questions and a minimal configuration. "Standard" brings questions on load balancing strategy and scaling policy. "Complex" brings questions on orchestration platform, service mesh, monitoring and logging aggregation.

Pattern 4 begins by asking how many items to collect, which gives a number N. The command then calls AskUserQuestion for each item from 1 to N and stores every answer. Once all N answers are collected, it writes one configuration file containing them.